# Questions and answers: effects of edits made with /ai-governance-legal:customize

The `customize` skill in the AI Governance plugin of Anthropic's claude-for-legal repository adjusts the practice profile that the plugin works from.

**What follows from moving risk posture from middle to conservative?**
The skill's example explanation names three effects: more use cases flagged conditional rather than approved, more AI impact assessment (AIA) follow-ups surfaced, and more conservative vendor AI redlines recommended.

**Where does a new escalation contact appear?**
The person is included on the relevant risk bands in the skills that route escalations: `/use-case-triage`, `/vendor-ai-review` and `/reg-gap-analysis`.

**What if the escalation chain is removed?**
The skill has Claude set it to `[Not configured]` and explain the effect, since sections are never deleted. Escalation-worthy items are still flagged by `/use-case-triage`, but they are not routed to a specific person.

**Does a new use case registry entry update earlier assessments?**
It does not. The next run of `/use-case-triage` matches against the entry, while existing AIAs stay as written until they are re-run.

**Can an edit reach other plugins?**
Changes to company name, industry, jurisdictions, practice setting or stage go to `~/.claude/plugins/config/claude-for-legal/company-profile.md`, and Claude is told to note that all 12 plugins are affected.

**Can guardrails be switched off?**
Most can be adjusted, once Claude has explained what the guardrail protects against and confirmed that the user understands the trade-off. Three are structural and not to be removed: `[verify]` tags on cited statutes and regulations, source attribution tags on retrieved content, and the `[review]` flag, which signals a need for legal judgment in place of a confident wrong answer.